A tools team developer wants a chart of which connected tools coworkers turn on and off in Claude. Some rows show that a change happened, but the before and after columns are blank, and she files it as a bug in her parser.

Her parser is fine. The rows come from `claude_user_settings_updated` activities in the Claude Compliance API feed, `GET /v1/compliance/activities`, where `mcp_tools_enabled` is the MCP tools setting. Its `previous_value` and `current_value` can be null or absent. When the activity's `organization_id` is null they are always null: the change is recorded, but its values are not returned. Even with `organization_id` set, they may list only the tools that changed, or be null or absent, because the setting covers all of the user's organizations. Her chart should show such rows as "changed, values unavailable" and not as all tools switched off.